Only the account-wide AWS organization policy exception has been seen by Anthropic to pass **Test setup**, the Claude Console's check for Enterprise Frontier Safeguards (beta) customer-owned storage on Amazon S3. A tighter exception should still suffice if it permits two calls made by IAM roles in Anthropic's AWS account. The calls are `sts:AssumeRole` and `sts:SetSourceIdentity`, and the calling roles have names that begin with `anthropic-storage-broker-` or `anthropic-review-broker-`.